A data migration assistant finishes with one step missing. The developer searches the main event log for a refused command or an approval prompt and finds neither, though a helper agent clearly never ran the step.

One explanation in Claude Managed Agents (beta, header `managed-agents-2026-04-01`) is a denial under the `auto` permission policy. When the server denies a subagent's tool call under `auto`, nothing is cross-posted to the primary thread, the session-level stream. The event and the error tool result appear only on the subagent's own thread stream, and the subagent keeps running.

To find the denial, read that thread: stream `/v1/sessions/{session_id}/threads/{thread_id}/stream`, or list past events in Python, since the stream doesn't replay earlier ones:

```python
for event in client.beta.sessions.threads.events.list(
    thread.id,
    session_id=session.id,
):
    print(f"[{event.type}] {event.processed_at}")
```